**Q: QuickBooks vs Xero in month-end-prep: what data comes from each?**

For the month-end-prep skill in Anthropic's Small Business plugin, QuickBooks supplies the P&L (profit and loss statement) and the transaction list. Xero supplies the P&L, bills, invoices and the bank-transaction queue. Each ledger has its own mapping file among the skill's reference documents: QuickBooks is mapped in `quickbooks-reconcile.md` and Xero in `xero-reconcile.md`. The skill treats the two as peers, alongside MYOB, NetSuite and Zoho Books, so whichever one is connected runs the close, using the same sequence and producing the same close packet.